**What's the smallest Ruby example that sends Claude a prompt and prints the reply?**

With the Anthropic Ruby SDK, call `messages.create` with `max_tokens`, `messages`, and `model`, then loop over the content blocks of the response:

```ruby
anthropic = Anthropic::Client.new

message = anthropic.messages.create(
  max_tokens: 1024,
  messages: [{role: "user", content: "Hello, Claude"}],
  model: Anthropic::Model::CLAUDE_OPUS_5_6
)

message.content.each { |block| puts block.text if block.type == :text }
```

Note the comparison in the last line: `block.type` is checked against the symbol `:text`. The loop prints `block.text` only for blocks of that type. For the model, the constant `Anthropic::Model::CLAUDE_OPUS_5_6` is one option, and a symbol such as `model: :"claude-opus-5-6"` is accepted as well.